# Code review: a provisioning script for Claude apps gateway on AWS

This review covers a script adapted from Anthropic's AWS example of Claude apps gateway, the private endpoint that forwards Claude Code requests to Amazon Bedrock. The example is a working illustration rather than a supported production deployment. The script targets a US region, a shared AWS account, and a shared build host.

**Comment 1: the Bedrock policy lists one resource.**

```json
"Resource": ["arn:aws:bedrock:*::foundation-model/anthropic.*"]
```

The policy must cover the cross-region inference-profile ARNs as well as the foundation-model ARNs. Please list both:

```json
"Resource": [
  "arn:aws:bedrock:${AWS_REGION}:${ACCOUNT_ID}:inference-profile/us.anthropic.*",
  "arn:aws:bedrock:*::foundation-model/anthropic.*"
]
```

The `us.anthropic.*` prefix fits a US region, and a non-US region needs its own prefix.

**Comment 2: the secrets policy uses a star.**

```json
"Resource": ["arn:aws:secretsmanager:${AWS_REGION}:${ACCOUNT_ID}:secret:gateway-*"]
```

In a shared account this pattern would also match secrets that belong to others. Give each secret its own ARN. Secrets Manager adds six random characters to the name, and `-??????` matches exactly those:

```json
"Resource": [
  "arn:aws:secretsmanager:${AWS_REGION}:${ACCOUNT_ID}:secret:gateway-jwt-secret-??????",
  "arn:aws:secretsmanager:${AWS_REGION}:${ACCOUNT_ID}:secret:gateway-oidc-client-secret-??????",
  "arn:aws:secretsmanager:${AWS_REGION}:${ACCOUNT_ID}:secret:gateway-postgres-url-??????"
]
```

**Comment 3: the database password is on the command line.**

```bash
--master-username gateway --master-user-password "$PGPASS"
```

For as long as `aws rds create-db-instance` runs, that argument can be read in the process table, and audit or EDR (endpoint detection and response) logs capture it. Since this host is shared, pass the password with `--cli-input-json` from a `0600` file. The same advice applies to monitored hosts.

**Comment 4: the connection string has no `sslmode`.**

```bash
GATEWAY_POSTGRES_URL="postgres://gateway:${PGPASS}@${DB_HOST}:5432/claude_gateway"
```

Append the parameter:

```bash
GATEWAY_POSTGRES_URL="postgres://gateway:${PGPASS}@${DB_HOST}:5432/claude_gateway?sslmode=verify-full"
```

Under `verify-full` the gateway encrypts its traffic to Postgres and verifies the certificate chain and hostname that the RDS server presents.